**Fixing "Marketplace is already added from a different source"**

The Claude Code error "Marketplace is already added from a different source" has two fixes, depending on which source you want. It arises when `--marketplace <source>` on the install command fetches a catalog whose name matches a marketplace you added from elsewhere. If the marketplace already on your machine is the right one, install from it by name:

```text
/plugin install <plugin>@<name>
```

If you prefer the new source, remove the existing marketplace and then run the install again:

```text
/plugin marketplace remove <name>
```